Automatic renewal is the default setting for a Claude Pro subscription. When a billing period ends, whether it is monthly or annual, the plan renews on its own, so access to Pro features continues without interruption. Subscribers who do not want to continue are not locked in, because the paid plan can be canceled at any time.